Picture an eval run in which a Claude-powered app's prompt edit, predicted to remove duplicate lookups, comes back cheaper while tool calls stay level. The bill fell for a reason nobody predicted, so the result is an unexplained confound that will not survive contact with production. The edit is rejected despite the saving. Eval-driven cost-reduction searches label this outcome a cost win with the wrong mechanism, a failure of the mechanism gate.